**Q: What's a "skill" in Claude for Google Workspace, and why would a team lead care?**

A skill is a saved process. When a way of working proves itself, Claude for Google Workspace (in beta) lets you save it as a skill, and your team then runs it the same way in Google Docs, Sheets and Slides. For a team lead, the point is consistency. Suppose one person arrives at a workflow that gives good results: saving it as a skill lets the rest of the team run that same process.